A single Markdown file holds both the settings and the system prompt of the agent in the claude-quickstarts Docker self-hosted sandbox demo. In `agents/sandbox-demo.md`, the frontmatter (the YAML block between the `---` lines) becomes the agent's configuration, while everything written underneath becomes the system prompt. Once both have been sent, the agent's ID and its version are written to `claude-lock.json`. The command that does the sending and the recording is `ant apply`, part of the `ant` CLI:

```sh
ant apply .
```